# How a Python MCP client holds a stdio connection

The Model Context Protocol (MCP) lets an application, the client, use tools that a separate program, the server, provides. In the MCP Python SDK (the example here requires version 2.4.0 or higher and Python 3.11 or higher), the `Client` object is the one thing a program talks to the server through.

A local server is described with `StdioServerParameters`, which holds the command that starts the server and that command's arguments. The program does not spawn the process itself. Handed these parameters, `Client` starts the server as a subprocess, exchanges messages with it over stdio, and settles on a protocol version with it.

```python
async def connect_to_server(self, server_command: list[str]):
    server_params = StdioServerParameters(command=server_command[0], args=server_command[1:])
    self.client = await self.exit_stack.enter_async_context(
        Client(
            server_params,
            mode="auto",
            client_info=Implementation(name="mcp-client-python", version="1.0.0"),
        )
    )
    response = await self.client.list_tools()
    print(
        f"\nConnected over protocol {self.client.protocol_version} with tools:",
        [tool.name for tool in response.tools],
    )
```

Once connected, the agreed version is available as `client.protocol_version`. The Python chatbot in MCP's "Build an MCP client" tutorial prints that value next to the names of the server's tools.

The connection has to outlive the method that opened it, because tools are called later, while queries are processed. For that reason the chatbot enters the `Client` context through `self.exit_stack`, an `AsyncExitStack` from `contextlib`. The connection then stays open after `connect_to_server` returns, and it lasts until the class's `cleanup` method closes it.

That open connection is what serves Claude's tool requests. When a reply from Anthropic's Messages API contains a `tool_use` block, which names a tool and its input, the client runs it with `await client.call_tool(tool_use.name, tool_use.input)`. The `call_tool` method also checks the result against the declared schema.